**A Claude Compliance API delete told me it "cannot tell whether the project exists". What does that even mean, and should I try again tomorrow?**

That wording belongs to the 403 `permission_error` with `organization_compliance_restricted` in `error.details.error_code`, seen when deleting in the new projects experience. One of the organizations your key reaches has compliance settings that don't allow this kind of project to be deleted through the Compliance API. As a result, the request can't determine whether the project exists, and it deletes nothing. Don't retry it. If the content has to be deleted, contact your Anthropic representative. The same response can also arrive after an earlier call already deleted the project.